`workspace_id` is an optional string query parameter of List Spend Limits (`GET /v1/organizations/spend_limits`), a beta endpoint of the Claude API. It takes a workspace ID of the form `wrkspc_...` and returns only the limits whose `scope.workspace_id` equals that workspace. The parameter is for Claude Console organizations only, where listing is in an early access preview, and other organizations get a 400 error.

```bash
curl "https://api.anthropic.com/v1/organizations/spend_limits?workspace_id=$WORKSPACE_ID" \
    -H 'anthropic-version: 2026-10-21' \
    -H 'anthropic-beta: spend-limit-reads-2026-09-26' \
    -H "Authorization: Bearer $ANTHROPIC_API_KEY"
```